A graduate student is running a small transcription app on her laptop for an oral-history project. Another program already occupies the address her local server would listen on, and she also wants American English as the default for her recordings. She asks which settings control these two things and whether she must fill them in.

The environment-variable reference for the scribe skill in the partner-built Zoom plugin, part of Anthropic's knowledge-work-plugins GitHub repository, lists two common app variables. `PORT` is the local server port. `LANGUAGE` is the default language code, with `en-US` given as the example. Neither is required. Since she has a reason to set both, she assigns `PORT` a free port number on her machine and sets the language like this:

```bash
export LANGUAGE="en-US"
```